# Limits of Workspace Folder Controls in Claude Desktop

Owners on the Enterprise plan can restrict which folders Claude Desktop works in by using the workspace folder control in Organization settings > Capabilities. The control is in beta and needs Claude Desktop 4.29.0 or later. An owner chooses "Allow only the folders on the list," or turns the control off to allow none, and can mark any listed folder "Read only."

## What "Read only" covers

The mark stops Claude's file tools from changing files in the folder, and file tools are all that it covers. In the Code tab, three other things can still modify a read-only folder and reach other folders: commands, MCP servers and hooks.

Two situations remove the protection entirely. First, Claude Desktop ignores the mark on any folder that holds the app's own data, and a home folder is one such folder. Second, the mark doesn't apply over SSH to Windows.

## Which list a session uses

Folder lists are kept per operating system, and each computer follows the list for its own OS. An SSH session takes the list of the computer it starts from. A session opened from a Mac to a remote machine is therefore governed by the Mac's list, whatever the remote machine runs.

## Side effects of limiting folders

Once folders are limited, two kinds of connection are blocked: WSL, and SSH to localhost. The list also doesn't build anything on disk. When an entry points to a folder that doesn't exist, Claude Desktop leaves it uncreated.